# Comparison: connectors coming into Claude Code, tools going out of it

MCP traffic between Claude Code and Claude Desktop runs in two directions, and each has its own configuration.

## Inbound: claude.ai connectors

In the desktop app's local and SSH sessions, the app itself delivers claude.ai connectors to Claude Code. The `disableClaudeAiConnectors` setting takes effect in those sessions only if it arrives through managed settings that reach the session, and only on Claude Desktop v6.6395.0 or later. Certain connectors that Anthropic adds without a sign-in, Claude Docs among them, stay on regardless.

Terminal, VS Code, JetBrains and Agent SDK sessions differ, since Claude Code fetches the connectors there. Listing a fetched connector in `deniedMcpServers` blocks that one alone. The `/mcp` command offers an on/off toggle for any fetched connector, scoped to the current project.

## Outbound: Claude Code as a server

`claude mcp serve` turns Claude Code into a stdio MCP server. The process keeps running and waits for a client on stdin and stdout. Claude Desktop becomes such a client through an entry in `claude_desktop_config.json`:

```json
{
  "mcpServers": {
    "claude-code": {
      "type": "stdio",
      "command": "claude",
      "args": ["mcp", "serve"],
      "env": {}
    }
  }
}
```

In this arrangement Claude Code only exposes its tools. Responsibility for getting the user's confirmation on each tool call lies with the connecting client.

Someone who wants fewer outside tools in a coding session needs the inbound controls. Someone who wants another application to use Claude Code's tools needs `claude mcp serve`.